**When to revoke an old Agent Proxy key**

The right moment to revoke a key on the Claude Code self-hosted Agent Proxy depends on why you are changing it. If you suspect a leak, revocation comes first, and the procedure to follow is the leaked-key response. If nothing is wrong and you are swapping keys on a plan, revocation comes late: the old key stays valid until its successor is installed and the `API:` line printed by `claude self-hosted-agent-proxy doctor` has passed. That second sequence is the planned replacement of the Agent Proxy key.